Changing a workspace rate-limit override with AWS credentials takes an access key ID and secret passed to curl's `--user`, a session token in `x-amz-security-token`, and the option `--aws-sigv4 "aws:amz:$AWS_REGION:aws-external-anthropic"`. An `anthropic-workspace-id` header goes along with them. That is the Claude Platform on AWS form of Set Workspace Rate Limits, shown here setting `fast_itpmca` to 0:

```bash
curl https://aws-external-anthropic.$AWS_REGION.api.aws/v1/organizations/workspaces/$WORKSPACE_ID/rate_limits/$RATE_LIMIT_ID \
    -H 'Content-Type: application/json' \
    -H 'anthropic-version: 2026-10-21' \
    --aws-sigv4 "aws:amz:$AWS_REGION:aws-external-anthropic" \
    --user "$AWS_ACCESS_KEY_ID:$AWS_SECRET_ACCESS_KEY" \
    -H "x-amz-security-token: $AWS_SESSION_TOKEN" \
    -H "anthropic-workspace-id: $ANTHROPIC_AWS_WORKSPACE_ID" \
    -d '{"limits": [{"type": "fast_itpmca", "value": 0}]}'
```